Tomás maintains a Python helpdesk bot for a university library, using Claude on Google Cloud's Vertex AI. He keeps pasting the same "call Claude, run the function it asked for" lines one after another and wants a single function instead. The conversation loop for multi-turn tool use does this:

```python
def run_conversation(messages):
    while True:
        response = chat(messages)

        add_assistant_message(messages, response)

        # Pseudo code
        if response isn't asking for a tool:
            break

        tool_result_blocks = run_tools(response)
        add_user_message(messages, tool_result_blocks)

    return messages
```

The helpers are application code. `chat` sends the history to Claude, `add_assistant_message` records the response, `run_tools` runs the requested tools, and `add_user_message` appends their result blocks before the next pass. The `if` line is pseudo code that Tomás must replace with a real check. Once a response contains no tool request, the loop breaks and the function returns `messages`.